Finding your AWS account tied to a different Anthropic organization during zero data retention (ZDR) setup on Amazon Bedrock leads to one question: does that organization hold your user profiles? If yes, repeat the access request in AWS and sign in to it this time. If no, the case belongs with your Anthropic account team, as does a Verification Portal that never displays the terms for offering ZDR to end customers. An expired 10-minute linking window is simpler, since a new access request in AWS is the whole fix.